**`npm run sentry-login`**

`npm run sentry-login` is the Sentry OAuth login step of the sentry-autofix quickstart for Claude Managed Agents, and `./agents/setup.sh` runs it. It prints a URL, obtains a grant with PKCE, and writes the access and refresh tokens to an Anthropic vault. The step exists because sessions that a webhook starts need their own Sentry credential. No Sentry token goes into `.env`, a command-line argument, or the agent prompt.